Devon, a sales rep, sometimes wants Claude to handle something for the whole team, sometimes wants a private chat, and sometimes just wants help while jumping between Slack conversations. He keeps leaving Slack for all three.

Claude Tag, in beta on the Team and Enterprise plans, gives him three surfaces inside Slack. For team work, he uses channel tagging: he tags @Claude in a channel, hands over the task, and follows the progress in the thread. For a private exchange, he starts a direct message with @Claude. For help wherever he happens to be, he clicks the Claude icon in Slack's AI assistant header, which opens the AI assistant panel on the right side of his Slack window. That panel is reachable from anywhere in the Slack app.